Suppose you want a check to run after each turn in Claude Code. If it should cover all sessions within a settings scope, or needs to be a deterministic script, define a Stop hook in your settings file; that hook can alternatively run a prompt for a model-evaluated check. If the check matters only for the session you are in right now, typing a condition is quicker, and the shortcut for that is `/goal`, whose condition is active in no other session.